**I assumed the model string for Claude Opus 5 is the same on every cloud. Can I just hardcode `claude-opus-5`?**

On most platforms you can, but the two Amazon Bedrock options use prefixed IDs:

| Platform | Claude Opus 5 model ID |
| :-- | :-- |
| Claude API | `claude-opus-5` |
| Microsoft Foundry | `claude-opus-5` |
| Claude Platform on AWS | `claude-opus-5` |
| Claude Models on Google Cloud (Google managed) | `claude-opus-5` |
| Claude Models on Google Cloud (Anthropic managed) | `claude-opus-5` |
| Amazon Bedrock | `anthropic.claude-opus-5` |
| Amazon Bedrock (bedrock-runtime) | `global.anthropic.claude-opus-5` |

Watch the AWS case in particular. Claude Platform on AWS takes the plain `claude-opus-5`, whereas Amazon Bedrock needs the `anthropic.` prefix and bedrock-runtime needs `global.anthropic.` in front.